**Did the company policy reach this laptop?**

A new data analyst at a retail chain has Claude Code running, but the team plugins her colleagues have are absent. The help-desk technician, Marcus, suspects her machine never picked up the organization's policy and wants to confirm it before he reinstalls anything.

Claude Code can tell him directly. Managed settings are the policy an organization delivers through server-managed settings, an MDM policy, or a `managed-settings.json` file, and they control which plugins get installed and allowed. Marcus opens Claude Code in a terminal on her laptop and runs:

```
/status
```

He then looks through the list of setting sources for `Enterprise managed settings`. If that label is missing, the managed source didn't load on this machine, and delivery of the policy is what he has to investigate. If the label appears, the managed source loaded and he can move on to other symptoms.